**Q: Surely Claude has to read every tool result in programmatic tool calling? Otherwise how does anything get filtered or decided?**

The script does that work. In programmatic tool calling (PTC) on the Claude API, Claude writes code that calls tools as functions inside the code execution container. Tool results go to that code, which handles them with normal control flow: loops, filters and branches. Suppose a tool returns a long list of orders. The script can loop over them, keep the ones that match a condition and output just those. Only that final output returns to Claude. Token cost therefore scales with the final output, not with the intermediate results that the script processed along the way.